Unlinking a user in the Sign in with Claude beta ends the sign-in connection, the lasting link between the app and that user's Claude account, but it is not a ban. The user isn't blocked, and their `sub`, the value from their ID token claims, doesn't change. An app that wants to stop the user from signing in again has to block that `sub` in the app itself.